A user who wants a past decision, a document or a discussion, and for whom it might sit in chat, email, cloud storage or a project tracker, is the case that the enterprise-search plugin from Anthropic (repository anthropics/knowledge-work-plugins) covers with its `search` skill. Requests that open with wording like "what did we decide on...", "where was the conversation about..." or "find that doc about..." are the trigger phrases named for it.